After Claude calls the `get_quote` tool in Anthropic's Python insurance chatbot example, the history gains entries made of content blocks, including a user turn whose content is a list with a `tool_result` block. The customer has no need to read these. The Streamlit interface therefore draws a message only when its content is plain text:

```python
if isinstance(message["content"], str):
    with st.chat_message(message["role"]):
        st.markdown(message["content"])
```

The filter that excludes tool use blocks is the type check `isinstance(message["content"], str)`.